Some tools on a wind-farm operator's internal Model Context Protocol (MCP) server were written without descriptions, and the Python developer's type checker also objects to passing their schemas straight through. He wants one small function that turns any server tool into a declaration for an agent in Claude Managed Agents (beta).

```python
from typing import Any, cast
from anthropic.types.beta import BetaManagedAgentsCustomToolParams
from mcp import types


def to_custom_tool(tool: types.Tool) -> BetaManagedAgentsCustomToolParams:
    return {
        "type": "custom",
        "name": tool.name,
        "description": tool.description or tool.name,
        "input_schema": cast(Any, tool.inputSchema),
    }
```

A custom tool's description is required and cannot be empty, so the function falls back to the name. The `cast` passes the schema dictionary unchanged to the SDK's typed parameter.

No `permission_policy` appears in this mapping. Custom tools default to `always_allow`, so he should add a policy to every tool.